**Q: Got a bare 401 from an MCP server, no WWW-Authenticate header at all. That means the server is broken and my client should give up, right?**

Not under Model Context Protocol (MCP) proposal SEP-985 (2025-07-16). If the 401 lacks the header, or the header has no `resource_metadata` parameter, the client's next move is to probe the MCP server for its OAuth 2.0 protected resource metadata:

```
GET /.well-known/oauth-protected-resource
```

If metadata is found, it includes the authorization server URL and the flow continues. Only when nothing is found there does the client abort, or else use pre-configured values. Keep in mind that SEP-985 is a Final, historical record; later changes appear in the current MCP specification and its changelog, which are authoritative.